A legal team that wants launch reviews tuned to its own record of blocking decisions, and not to a generic list of risks, is the audience for a plugin in Anthropic's claude-for-legal repository on GitHub. That plugin learns a risk calibration from past launch reviews and is built around it. It covers launch review, marketing claims review, feature risk assessment and quick "is this a problem?" triage, and it is called the Product Counsel Plugin (product-legal).